**Q: We run on Claude Platform on AWS. Can I reuse the bearer-token curl from the Anthropic API to read a session thread's events?**

The AWS form of the beta List Session Thread Events call for Managed Agents uses a different host and different credentials. It goes to a regional `aws-external-anthropic` host, and curl signs it with AWS SigV4:

```bash
curl https://aws-external-anthropic.$AWS_REGION.api.aws/v1/sessions/$SESSION_ID/threads/$THREAD_ID/events \
    -H 'anthropic-version: 2026-10-21' \
    -H 'anthropic-beta: managed-agents-2026-04-01' \
    --aws-sigv4 "aws:amz:$AWS_REGION:aws-external-anthropic" \
    --user "$AWS_ACCESS_KEY_ID:$AWS_SECRET_ACCESS_KEY" \
    -H "x-amz-security-token: $AWS_SESSION_TOKEN" \
    -H "anthropic-workspace-id: $ANTHROPIC_AWS_WORKSPACE_ID"
```

Your access key ID and secret go in `--user`, the session token goes in `x-amz-security-token`, and the workspace goes in `anthropic-workspace-id`. The region appears twice, once in the hostname and once in the signing string.